**Our pipeline has to make Claude call one specific tool, and I'd like reasoning on too. Does the thinking mode affect that?**

It does. Forced tool use, where the request requires Claude to call a tool, interacts differently with the two thinking modes on the Claude API. With extended thinking (`thinking.type` `"enabled"` plus `budget_tokens`), the combination returns an error. That rules it out on Claude Haiku 4.5 and Claude Opus 4.5, where extended thinking is the only thinking mode.

With adaptive thinking (`thinking.type` `"adaptive"`), the outcome depends on the model. Switching modes removes the blanket error, but it doesn't guarantee support, so confirm the behavior for the exact model your pipeline calls before you rely on forced tool use with thinking.